**If I don't give Claude's compaction edit any threshold, does it just wait until the context window is completely full?**

No. Threshold compaction (beta, header `compact-2026-01-12`) has a fixed default trigger. When a Messages API request includes the `compact_20260112` edit with nothing else set, compaction begins at 150,000 input tokens. These two Python settings behave the same way:

```python
context_management={"edits": [{"type": "compact_20260112"}]}

context_management={"edits": [{
    "type": "compact_20260112",
    "trigger": {"type": "input_tokens", "value": 150000},
}]}
```

At that point the API summarizes older context and continues the response from the summary. To compact at a different size, change `value` in `trigger`. It must be at least 50,000 tokens, and `input_tokens` is the only trigger type supported.